`anthropic-version` needs no setup in the Anthropic TypeScript SDK, which sends it automatically with the API version tied to the SDK's major version. You can override the header for a single call through the second argument:

```typescript
const message = await client.messages.create(
  {
    max_tokens: 1024,
    messages: [{ role: "user", content: "Hello, Claude" }],
    model: "claude-opus-5-6"
  },
  { headers: { "anthropic-version": "My-Custom-Value" } }
);
```

Be aware that the override might produce incorrect types, as well as other unexpected or undefined behavior in the SDK.